**Q: Which Anthropic Java SDK release brought the `compaction` parameter, and is it beta?**

A: It arrived in version 2.63.0 (2026-09-15) as a beta feature, along with signed compaction blocks. The SDK models the parameter as a `CompactionConfig` union.

Other API additions in version 2.63.0 of the Anthropic Java SDK were:

- `thinking_mismatch_allowed` entries in `input_transformations` (beta)
- auto mode tool permissions for Claude Managed Agents
- `url_sources` on the web fetch tool
- a `workspace_id` parameter on user profiles methods
- enum types for workspace data-residency geo fields